**Q: For `AADSTS9010010` on a Claude Desktop managed MCP server, which is less disruptive: registering the URL in Entra, or omitting the resource parameter?**

Omitting the parameter changes nothing in Microsoft Entra ID. The token is for the API that **Scope** names, and Claude Desktop doesn't check that this API belongs to the server, so enter a scope of the server's own API.

Registering the URL as an Application ID URI needs permission to edit the API's app registration. If the URL is on a domain your tenant hasn't verified, such as a vendor's hostname, the steps move every app that uses the API to v2.0 tokens, unless you use one of the documented alternatives. Entra ID also still refuses a token if a requested API scope belongs to a different app registration.